**Skill ID and version ID for custom skills**

The skill ID of a custom skill for Claude stays the same when a new version is created. The update receives its own version ID, and that version ID tracks the change. The Claude Cookbook's Financial Analyzer skill illustrates this. Its initial version holds benchmarks for the tech, retail, financial and manufacturing industries. A later version, created under the unchanged skill ID, adds healthcare benchmarks and is identified by a version ID of its own.